Two dated header values show up in every example call that lists a session thread's events, whether the call goes to the Claude API, Claude Platform on AWS or Google Cloud (Anthropic managed). One sets the API version: `anthropic-version: 2026-10-21`. The other names the Managed Agents beta: `anthropic-beta: managed-agents-2026-04-01`. The endpoint in question is the beta List Session Thread Events route, `GET /v1/sessions/{session_id}/threads/{thread_id}/events`.